**Plugin relevance signal matching runs locally**

Relevance signal matching is how Claude Code decides whether to suggest a marketplace plugin: it tests the patterns in the plugin's `relevance` block against the current session, such as the working directory or files Claude has read. This matching happens on the user's own machine and adds no network traffic. Claude Code does not report which signals matched, and it does not report their values, either to Anthropic or to the marketplace operator who wrote the entries.